**Someone told me Vanta hooks up to Claude through MCP. True? And what does the connection give you?**

True. Vanta's listing in Powered by Claude, Anthropic's curated directory of businesses that use Claude, says that Vanta integrates with Claude via the Model Context Protocol, or MCP. The purpose of the integration is to provide a natural language interface for compliance data, which means users can ask about that data in ordinary language. Audits, controls and evidence are the kinds of data that the listing names as open to direct queries. Vanta appears in the directory under the Cybersecurity category.